A developer at a dental insurance processor is building a claims triage service on the Claude API, and the claims contain patients' treatment details. He reasons that the strongest protection must be immediate deletion, and he plans to wait for a no-storage agreement before launch.

For protected health information (PHI), meaning individually identifiable health information, the arrangement to use is HIPAA readiness. Zero data retention (ZDR) means that prompts and responses are not stored at rest after the response returns, with exceptions for law and misuse. HIPAA readiness does not require immediate deletion. It applies a broader set of privacy and security safeguards than ZDR: encryption, access controls, and audit logging that protect PHI throughout its lifecycle.

His organization does not need ZDR in addition. It needs a signed Business Associate Agreement (BAA) and a HIPAA-enabled organization, and the service should use the features listed as eligible for HIPAA readiness.